Whether an edit is risky in a conversation moving to Claude Opus 5.6 depends on which models produced its thinking blocks. For a conversation begun on Claude Sonnet 5 or Claude Opus 4.1, 4.5, 4.6, 4.7, 4.8 or 5, failure requires that it already contain blocks from a preserved-thinking model, Claude Opus 5.6 being one. With Claude Sonnet 5.6, Claude Sonnet 5.5 or Claude Opus 5.5 as the origin, the pre-switch blocks are tested as well. The test, which looks for changed `system`, `tools`, or earlier messages, is the prefix check.